**Q: Privacy law is roughly the same everywhere these days, so I figure the privacy-legal DSAR skill's analysis holds no matter where the requester is. Am I wrong?**

You are. The dsar-response skill in Anthropic's claude-for-legal repository assumes the jurisdictional scope specified in your configuration, and it does so because privacy rules, response deadlines and lawful bases vary materially by jurisdiction. It draws the contrast between GDPR, state consumer privacy laws and sectoral regimes.

The skill carries an explicit warning about this. If the data subject, the processing activity or the controller is in a different jurisdiction than the one configured, its analysis of the Data Subject Access Request (DSAR) may not apply as written. Any one of those three being elsewhere is enough to raise the caveat.